**My Claude Code `WorktreeCreate` hook exited 1 for a minor warning, and the worktree wasn't created. Isn't 2 the only blocking exit code?**

The worktree events don't follow that pattern. For `WorktreeCreate`, any non-zero exit code makes worktree creation fail, so exit 1 stops it just as exit 2 does. Exit 0 is the only code that doesn't trigger that failure, so a warning shouldn't be signaled through a non-zero exit code here.

`WorktreeRemove` is similar but has a condition attached. Any non-zero exit code causes worktree removal to fail if the directory still exists afterward.